A user whose admin controls plugins may find that the plugin suggested for vendor negotiation prep in Claude Cowork has not been made available. That does not block the work. Asking Cowork to compare the current agreement with the renewal proposal, build a redline table of the changes, and write a negotiation brief still works with no plugin added. The step to skip in that case is adding the Operations plugin, which ships `/vendor-review`.